**Two ways to start a C++/CLI wrapper project**

Building a wrapper so that a C# app can call a native C++ library, such as the Zoom Video SDK on Windows, begins with a C++/CLI class library. There are two routes to one, according to the Video SDK Windows UI guide in the Zoom plugin of Anthropic's knowledge-work-plugins repository. A C++ project that already exists can have `/clr` added to it. Otherwise, a new project is created in Visual Studio from the template called "CLR Class Library (.NET Framework)".